**Why does the supplier escape skill care how old my usage export is? I just need a volume for the RFQ.**

The volume in a request for quotation (RFQ) is what the supplier prices against. The `supplier-escape-to-alternate-source` skill in the Claude for Manufacturing plugin warns that a stale export understates demand, and that a supplier priced against the wrong annual volume returns a bid nobody can use. It therefore instructs Claude to check the freshness of the usage and demand exports before quoting a volume to a supplier, and to state the window that each figure came from.